**Click or script: two routes to a Claude workspace's inference geo settings**

Each Claude Platform workspace holds two settings about where model inference may run. `allowed_inference_geos` restricts the geos that the workspace can use. `default_inference_geo` supplies a geo when a request names none, has to be among the allowed geos, and gives way to any request that names another allowed geo. Enforcement therefore comes from the allowed list.

*By hand, in the Claude Console.*

1. Open `platform.claude.com/data-controls/residency`. Should the **Data controls** page appear instead, look for its **Data residency** section.
2. Choose the workspace in the dropdown next to the **Data residency** heading.
3. Under **Inference geo**, use **Allowed** for the permitted geos and **Default** for the fallback.
4. Click **Save** and then **Confirm**.

Menus that are absent or disabled can mean that your role lacks permission, and an organization admin can make the change for you.

*By script, with the Admin API.* Both fields go inside the `data_residency` object, in a Create Workspace request for a new workspace or an Update Workspace request for an existing one. An update need not repeat both fields. A script that only changes the fallback can send `default_inference_geo` alone, and `allowed_inference_geos` keeps its value.

*Where neither route changes anything.* On Claude Models on Google Cloud (Anthropic managed), these settings are not configurable. All inference geos are allowed, the default is `"global"`, and the Console shows both as read-only. US-only inference there comes from `inference_geo: "us"` on every request. Workspace geo, which covers data at rest and endpoint processing, is fixed on that platform as well.